What happens when an upstream MCP server's name resolves to something other than a private address? With default settings, the proxy in an MCP tunnel on Claude Platform (the feature is in research preview) dials nothing beyond `10.0.0.0/8`, `172.16.0.0/12` and `192.168.0.0/16`, the RFC1918 ranges. A resolved address outside that set fails the check, and the proxy writes this to its logs: `IP validation failed: <ip> is not a private address`.